**Q: After a leak, I published a fresh agent identity key set and restarted all our self-hosted Claude Managed Agents servers. Is the stolen key useless now?**

Not yet. Receivers, the MCP servers or gateways that check your agents' tokens, accept the leaked key until they get the new key set.

On your side, check that each server logs the new key's ID as `signing_key_id`. Then contact the owner of every receiver and have them do three things:

1. Fetch or paste the new key set now.
2. Confirm that every instance dropped the leaked key.
3. After that confirmation, revoke each session or credential that was issued for your tokens.